**Google Cloud screens the request first**

Before Anthropic sees a call to Claude Models on Google Cloud (Anthropic managed), Google Cloud checks it. To troubleshoot a 403 on this platform, work through three questions:

1. Is `claude.googleapis.com` turned on for the project?
2. Does the IAM role of the caller allow this request?
3. Is the path a route that Google Cloud offers?

The third failure cannot be solved with any IAM role. It identifies itself through the text `Permission 'UNKNOWN' denied`.